**One-week retention for risk reviews: allowed?**

*I want `retention_age: 168h`. Self-hosted Claude Managed Agents.*

You won't get one week, because `672h` (28 days) is the floor for `risk_detection.retention_age`, the setting for how long reviews and past checks are kept. The outcome of a shorter value depends on `risk_detection.serve`.

When `serve` isn't set and the server offers risk detection, it substitutes `672h` for your value. It still deletes data, at that age, and the deletion can't be undone.

When you set `serve: true` explicitly, the short value is fatal. This configuration stops the server from starting:

```yaml
risk_detection:
  serve: true
  retention_age: 168h
```

Use `672h` or more so that the file matches what the server does, or leave the setting empty to delete nothing.